**Incident review: the archived staging environment (Claude Managed Agents)**

*Summary.* An engineer archived the wrong environment in Claude Managed Agents, the beta feature that uses the header `anthropic-beta: managed-agents-2026-04-01`. An environment is an object that a session references, so the team could no longer start sessions against it.

*What happened.* The engineer wanted to hide an environment for a week and bring it back later. They called ArchiveEnvironment, `POST /v1/environments/{environment_id}/archive`, with the ID of the shared staging environment. Nothing appeared broken at first, because sessions already using an archived environment keep going. The problem surfaced when new sessions could not reference it.

*Why it could not be undone.* Archiving is final. The API offers no unarchive operation, and an archived environment is read-only.

*Recovery.* The team made a replacement with CreateEnvironment (`POST /v1/environments`) and pointed new sessions at it.

*Changes adopted.*

1. Before retiring anything, find the candidates with ListEnvironments (`GET /v1/environments`) and confirm the target with GetEnvironment (`GET /v1/environments/{environment_id}`), which returns the environment's details.
2. When the goal is only to change settings, use UpdateEnvironment (`POST /v1/environments/{environment_id}`) while the environment is still unarchived.
3. Treat archive and delete as separate operations. DeleteEnvironment (`DELETE /v1/environments/{environment_id}`) deletes the environment and returns 204. ArchiveEnvironment keeps it in a terminal read-only state.
4. Require a second person to check the ID before a script calls `client.beta.environments.archive` or `client.beta.environments.delete`, the Python and TypeScript SDK methods for these two operations.